Claude Duet is an agent from Anthropic, which describes it as "proactive." It checks tools that a user has connected, with email and calendar given as Anthropic's examples, and it picks up tasks without waiting for the user to ask. Anthropic gave this description on December 10, 2026, when the product came out of research preview.